On her first day at a fitness-streaming startup, a junior engineer clones the video app and finds an empty line in the configuration file for the value that tells Zoom which app this is. The variable she needs is `ZOOM_VIDEO_SDK_KEY`. According to the Video SDK environment variable reference in the Zoom plugin, a partner-built Claude plugin in Anthropic's knowledge-work-plugins repository, this key is required and holds the Video SDK app identity. Its value is not something the team makes up. It lives in Zoom Marketplace: open the Video SDK app, then App Credentials. She copies it from there into the project's `.env` file:

```bash
ZOOM_VIDEO_SDK_KEY="your_video_sdk_key"
```

The same App Credentials page also holds `ZOOM_VIDEO_SDK_SECRET`, which the reference marks as required but for the server only.